**If I lower `max_tokens`, will Claude wrap up its answer neatly within the limit?**

*I've been treating it as a length hint to speed up responses.*

It is a hard limit on the length of the generated response. When the output reaches `max_tokens` tokens, the Claude API cuts it off, possibly in the middle of a sentence or even a word, and you might need post-processing to clean up the result.

The cap does prevent overly long outputs, but as a latency technique it is blunt. It usually fits best for multiple-choice or short-answer responses, where the answer appears right at the beginning. To get a reply that is short and still complete, ask Claude in the prompt to be concise or give it a sentence or paragraph limit.